**What does "managed" actually cover in Claude Managed Agents? Marketing word, or real features?**

It refers to the agent harness, the setup that runs Claude as an autonomous agent. Claude Managed Agents launched in beta on April 8, 2026 as a fully managed harness with three named pieces: secure sandboxing, built-in tools, and streaming over server-sent events. Developers received those as part of the product instead of assembling them. The developer's side of the work at launch was to create agents, configure containers and run sessions through the API. Because it was a beta, all endpoints required the `managed-agents-2026-04-01` beta header.